**Q: My Claude replies sometimes stop at `max_tokens`, and I wrote my own loop to continue them. Does the TypeScript SDK have something built in?**

Yes. The Anthropic TypeScript SDK (`@anthropic-ai/sdk`) exports `betaAutoResumeMiddleware`, which finishes turns that stop early. When a response ends at `max_tokens`, at the server timeout or at `pause_turn`, the middleware resumes the turn, and your single call returns all the output as one response.

Three kinds of request are outside its reach: requests that set `thread`, `countTokens()` calls, and batches. The middleware doesn't act on them, and they don't receive the `resumption-2026-10-08` beta. If one of those requests needs that beta, pass it yourself in `betas`.